**`baa_confirmation_required` and `workspace_policy_violation`**

`baa_confirmation_required` is returned by the Admin API on an attempt to attach a customer-owned Google Cloud Storage bucket when the organization has a Business Associate Agreement (BAA). The fix is to turn on Enterprise Frontier Safeguards (EFS, in beta) in the Claude Console and select the checkbox about protected health information. `workspace_policy_violation` means that the organization's policy refuses the request, for example because it requires Anthropic Human Review. Change the policy first. Both codes appear in `error.details.error_code`.